After a year on one mobile app, Priyanka notices that Claude Code starts sessions aware of some saved notes but not others. She opens its notes index and finds it runs to about 300 lines.

The file is the auto memory index, `~/.claude/projects/<project>/memory/MEMORY.md`. Auto memory is the collection of notes Claude saves across sessions, and this index points to topic files that hold the detail. While auto memory is on, Claude Code loads only the first 200 lines of the index at session start, capped at 25KB. Entries past either limit are not part of that load.

Claude creates and updates `MEMORY.md` as it works, but the file is not off limits: Priyanka can edit it or delete it. Trimming outdated entries brings the pointers she cares about inside the first 200 lines and 25KB.